# Runbook: first rollout of Claude Code self-hosted runners on Kubernetes

Runners are the processes that execute Claude Code cloud sessions inside your network. Self-hosted environments are in public beta on Team and Enterprise plans.

**Namespace.** It has to exist before the Secret and the Deployment:

```bash
kubectl create namespace claude-runners
```

**Environment secret.** Use the value from the **Copy environment key** step in the admin UI. Passing it through a file keeps it out of shell history. Run this command, paste the value, press Enter, then press Ctrl-D:

```bash
(umask 077 && cat > ./environment-secret)
```

Create the Secret, then delete the local file:

```bash
kubectl create secret generic claude-runner-environment-secret -n claude-runners --from-file=environment-secret=./environment-secret
```

**Deployment.** The recipe is a Deployment called `claude-runner` with 3 replicas and `terminationGracePeriodSeconds: 90`. It mounts the Secret read-only at `/etc/claude`, and the container's args are:

```yaml
args:
  - self-hosted-runner
  - --environment-secret-file
  - /etc/claude/environment-secret
  - --capacity
  - "4"
  - --base-dir
  - /workspace
```

No CPU or memory `resources` are included. Add a block that matches the capacity you run, since `--capacity` caps concurrent sessions and they all share the container.

**Probes.** Readiness and liveness both request `/healthz` on port 8080. Readiness uses `initialDelaySeconds: 5` with `periodSeconds: 10`, and liveness uses `initialDelaySeconds: 30` with `periodSeconds: 30`. Together these settings have Kubernetes restart a non-serving runner within about 90 seconds.

**Watch the first start.** Check the pod's events. Registration and startup checks must finish before anything answers on the health port. When liveness fails in that window, there are two fixes: a larger `initialDelaySeconds` on the liveness probe, or a `startupProbe`.